**My MCP task says it needs input, but where is the question?**

*I'm new to MCP Tasks and following SEP-2322. `tasks/get` shows `input_required`, yet I can't find what the server wants. Shouldn't it be in that response?*

No. In the persistent workflow of SEP-2322 (the Model Context Protocol's Multi Round-Trip Requests proposal, created 2026-02-03), where the server keeps state in a task, `tasks/get` does not carry the input requests. When it shows `input_required`, the client must call `tasks/result`, whose response includes the `inputRequests` field. The client should then build its answers and send them with `tasks/input_response`, or it may decline and cancel the task. SEP-2322 is a historical record of the accepted design, so check the current MCP specification for authoritative requirements.